**Worked example: four questions in one ChatGPT Ads campaign**

Suppose a small retailer is preparing a ChatGPT Ads campaign and has added OpenAI Ads Optimizer, the plugin by Automations.app, from the Claude marketplace. The order below is illustrative, and the account of each skill follows Automations.app's description.

*Is the account ready to launch?* The retailer turns to `ads-readiness-audit`. This skill assesses four things for ChatGPT Ads: eligibility, setup, billing readiness and the dependencies of a campaign launch. It makes no changes to the account while doing so.

*How should the ads be organized?* For this, `ad-group-architecture` builds a clean hierarchy. The retailer's groups would be arranged around meaningful themes, pointed at distinct destinations and given analysis-friendly names.

*What might spending look like?* The retailer uses `budget-pacing-scenario`, which constructs spend scenarios that are both bounded and hypothetical. Exploring them starts no payment, and the campaign settings stay as they were.

*Why do the numbers differ?* Later, with results in hand, the retailer finds that Ads Manager, the analytics tool and the CRM (customer relationship management system) report different totals. The skill for that situation is `attribution-reconciliation`, which explains such gaps by using matched definitions and by accounting for uncertainty.

Of the four skills, the readiness audit and the budget scenarios are the two whose descriptions explicitly rule out altering the account or the campaign.